What are structured outputs for? This stable Claude Platform feature takes a JSON schema that the developer includes in a request and makes Claude's response follow it. A schema describes the fields that a JSON document has and the type of each one. The feature suits an application that needs Claude's answer in the format of an API response, for instance a body with `status`, `data`, `errors` and `metadata` fields that the application then returns from its own endpoint. It works on supported models such as `claude-opus-5-6`.